Schedules in self-hosted Claude Managed Agents can fail to start sessions even though the scheduled deployment's runs contain no error. Two causes fit that picture. The servers may have been busy or down, which produces late and skipped runs. Or the server may use your own authorization service, and on such a server schedules don't run.